Dozens of supplier-drafted agreements have landed on an in-house contracts manager's desk, each to be checked against the company's standard negotiating positions. He wonders whether a chat window is the right tool. Anthropic's guide to Claude for the legal industry recommends Claude Cowork, the desktop application where Claude works across local files and connected apps, whenever work spans multiple files, multiple apps or multiple steps. His task resembles one of the guide's three examples: comparing third-party paper, meaning contracts drafted by the other side, against the firm's playbook. The other two are reviewing every contract in a data room and drafting a PIA (privacy impact assessment) from a folder of prior assessments. Claude Chat, by contrast, is suggested for work that fits inside a single conversation.